# Walkthrough: from draft plan to flags in a full rebalance prep

An advisor using Anthropic's Claude for Financial Advisors plugin runs a full rebalance prep with the `portfolio-rebalance-review` skill. The later sections of the drift-analysis template are filled in the following order.

**First, Draft Rebalance Plan.** The plan table and totals produced in the skill's Step 4 go here, followed by one line with two possible values:

```markdown
**Tax-advantaged accounts first:** [yes | the household has none]
```

**Next, Before / After.** This section comes directly after the draft plan. Its table has four columns, Asset Class, Target %, Current % and After Draft Plan %, so each asset class shows its target, its present weight and its weight under the draft.

**Then, possibly, a performance comparison.** Suppose the advisor asked to compare the current book of holdings with the proposed book, and the proposed book was saved. Both conditions are met, so the line appears. It covers the periods for which both books have history and gives the difference between them. If a recently added holding cut the shared window down, the line states how short that window is. Had either condition failed, the comparison would be left out.

**After that, Flags.** The first two entries concern the allocation. "Band breaches" names each sleeve (a segment of the allocation) that falls outside its band and by how much, or says "none". "Cash drag" states the household's cash as a percentage, set against the cash sleeve of the reference, meaning the yardstick the document measures against, and adds any known reason for holding that cash.